Someone tidying the Claude Console at a car rental firm archives an environment that looked unused. The next morning a developer runs `ant apply` (`ant` CLI 1.30.0 or later), which keeps Claude API resources in sync with repository files, and the plan closes with `This plan cannot be applied:` followed by the reason. The command exits with `refusing to apply`.

The block appears whenever a managed resource was edited, archived, or deleted outside its files. When the repository's version is the one to keep, add the flag:

```bash
ant apply --force
```

`--force` either overwrites the outside edit or creates a replacement resource. For the rental team, the archived environment is replaced by a new one built from its file. Had a colleague changed a setting in the Console, that change would be overwritten.